**Q: What should I set up first, before asking for any grant or donor work?**

Do two things once for the Claude for Nonprofits fundraising skills in Claude Cowork. First, have Claude create a map of where your organization's records are kept, using the `/where-things-live` skill. The map lists each kind of record and its location, so Claude knows where to look in future tasks. Second, have Claude create a voice guide for your organization's writing style with the `/org-voice-guide` skill, so drafts sound like you. Both are worth doing before anything else, because every other skill in the plugin uses the map and the voice guide.